Eight specialized skills are bundled in one Claude marketplace plugin for the Hugging Face ecosystem. One handles Hugging Face Hub operations through the HF CLI (command-line interface), one tracks experiments with Trackio, and one executes compute jobs. The other five cover reusable tool building, research paper publishing, model evaluation, dataset creation and management, and model training. The plugin containing all 8 is Hugging Face Skills.